**Does the compliance feed's plugin download event only cover Claude Code? I assumed so.**

It covers more than that. In the Claude Compliance API (`GET /v1/compliance/activities`), `claude_plugin_downloaded` records that the archive of the plugin version a member was served was downloaded to install or update the plugin in one of the member's Claude apps: Claude in the browser, the Claude desktop app, Claude Code, or a cloud session.

The activity carries `marketplace_id` (the marketplace the plugin belongs to) and `plugin_id` (the plugin downloaded). `plugin_version_id` names the downloaded version but is optional, and it is unset for a plugin that predates version records. Not every fetch counts: re-syncs and fetches that only display the plugin's files in the browser are not recorded.